For a user who wants Claude to reach Vanta's security and compliance platform, the link runs through the Vanta MCP (Model Context Protocol) server. The product that sets up this link is the Vanta plugin, which has its own listing among the plugins in the Claude marketplace, at claude.com/marketplace/plugins/vanta.